Roughly 70 to 80% of one model's usage at Impel, a company that builds vertical AI solutions for automotive dealers and OEMs, goes to code generation by the engineering team. What is left over serves knowledge work in which reasoning, specifically, is the bottleneck. The model with that split is Claude Fable, as reported in Anthropic's customer case study on Impel.